**Need a full `Program.cs` that asks Claude about a photo**

*I keep finding fragments. Could someone post one whole file, usings included?*

This program uses the Claude API C# SDK. It imports `Anthropic` and `Anthropic.Models.Messages`, creates an `AnthropicClient`, and awaits `client.Messages.Create` with `Model = "claude-opus-5-6"` and `MaxTokens = 1024`. The single `UserMessageParam` lists its `ImageBlockParam` entries first and ends with a `TextBlockParam` that asks the question. `Content` has to be an explicit `List<ContentBlockParam>`, since a bare `[...]` there is error CS9174.

```csharp
using System;
using System.Collections.Generic;
using System.IO;
using System.Linq;
using Anthropic;
using Anthropic.Models.Messages;

AnthropicClient client = new();

string photo = Convert.ToBase64String(File.ReadAllBytes("shelf.png"));

var response = await client.Messages.Create(new MessageCreateParams
{
    Model = "claude-opus-5-6",
    MaxTokens = 1024,
    Messages =
    [
        new UserMessageParam
        {
            Content = new List<ContentBlockParam>
            {
                new ImageBlockParam { Source = new Base64ImageSource { Data = photo, MediaType = MediaType.ImagePng } },
                new ImageBlockParam { Source = new UrlImageSource { Url = "https://example.com/chart.jpg" } },
                new TextBlockParam { Text = "What is in these images?" },
            },
        },
    ],
});

foreach (var text in response.Content.Select(b => b.Value).OfType<TextBlock>())
{
    Console.WriteLine(text.Text);
}
```